Every Monday a marketing analyst selects the text of competitors' blog posts, pastes it into Claude piece by piece, and cleans up the stray menu text. Web fetch replaces that routine. It is a Claude feature that retrieves content directly from web pages when given specific URLs, so Claude can access and analyze the full content of articles, blog posts and other pages.

Web fetch works when "Web search" is toggled on. With a supported model such as Opus 5, the analyst clicks the "+" button in the lower left corner of the chat window, selects "Web search," then pastes the URL with his question. The new Claude experience has no toggle. Web fetch counts toward usage limits, and on a free account a long article is retrieved whole into Claude's context window, which can consume a significant portion of the limit.